An agent joining a customer's Zoom collaborative browsing session uses a URL that contains a PIN, in the form `https://cobrowse.zoom.us/agent?pin={PIN}`. That PIN first appears on the customer's side, where the page shows it once the session has started:

```javascript
alert(`Your session PIN: ${session.pin}`);
```

In the Zoom plugin's example for the Zoom Cobrowse SDK, the value is `session.pin`, a property of the session object returned by `await cobrowse.startSession()`.